Three days before a rollback, an animation shop added two of its own worker machines and gave them a brand-new key. The backup it restored is five days old, and that key no longer shows up in the environment's key list.

A database restore of self-hosted Claude Managed Agents removes environment keys that were created after the backup. Workers use these keys to authenticate. When a key made for your own workers is missing, the fix is to give them a new one with the `mint-key` command of `cma-server-admin`:

```bash
echo "$ANTHROPIC_API_KEY" | ./cma-server-admin mint-key \
  -base-url http://127.0.0.1:8400 -env env_01595EKxaaTTGwwY3kyXdtbs -key-file -
```

The `-env` value is the environment's ID, which `ant beta:environments list` returns. The shop runs this in the terminal where its client points at the restored server, and then hands the new key to the two machines.